**Compiler error CS0104 with the Anthropic C# SDK**

CS0104 is the C# compiler error for an ambiguous name. With the Anthropic C# SDK (13.1.0) it appears when one file imports both `Anthropic.Models.Messages` and `Anthropic.Models.Beta.Messages` and then uses an unprefixed name such as `MessageCreateParams`, which both namespaces define. For beta calls to the Claude API, the safest fix is to import only the Beta namespace.

```csharp
// Ambiguous: MessageCreateParams raises CS0104
using Anthropic.Models.Messages;
using Anthropic.Models.Beta.Messages;
```

```csharp
// Safest for beta calls
using Anthropic.Models.Beta.Messages;
```